TryPick method names on `RawMessageStreamEvent`, the streaming event type of the Claude API C# SDK, leave out the `Message`/`Raw` prefix. The set is:

- `TryPickStart`
- `TryPickDelta`
- `TryPickStop`
- `TryPickContentBlockStart`
- `TryPickContentBlockDelta`
- `TryPickContentBlockStop`

Each one checks for a kind of event and passes it back through an `out` variable, as in `streamEvent.TryPickContentBlockDelta(out var delta)`. Because of the naming rule, `TryPickMessageStop` does not exist.